**Q: I set the `modelPricing` multiplier to 1.2, and some machines print a warning and skip it. Is it limited to discounts?**

That depends on the version. In Claude Code's managed `modelPricing` setting, a `multiplier` above 1, up to a maximum of 10, marks every cost figure up, but a markup requires Claude Code v2.1.271 or later.

```json
{
  "modelPricing": {
    "multiplier": 1.2
  }
}
```

Earlier versions ignore a `multiplier` above 1, show a warning, and keep the rest of the setting, so any per-model rates in `overrides` remain in effect. Update the machines that show the warning to v2.1.271 or later to get the marked-up figures.